A lawyer at a family-owned food company learns that a conflict exists on a new dispute but will be waived. She asks whether the tool that logs the dispute can also draft the waiver document.

The `/matter-intake` skill in the litigation-legal plugin of Anthropic's claude-for-legal repository does not do that, because writing the waiver is outside the skill. Its conflicts check offers `waived` as one of four statuses, alongside `cleared`, `pending` and `not-run`, and treats it as rare.

Choosing `waived` requires a conflict-waiver rationale. The skill captures three things about the waiver: that one exists, who signed it and where it lives. The lawyer therefore needs the waiver prepared and signed elsewhere, and she brings the rationale, the signer's name and the document's location to the intake.